**Q: Our legal team is in the Netherlands. The example playbook in Anthropic's Legal Productivity Plugin is jurisdiction-neutral, so we can start with the defaults, can't we?**

A: No, the defaults are not neutral. The default playbook examples in the Legal Productivity Plugin (anthropics/knowledge-work-plugins) reflect U.S. legal positions and jurisdictions, specifically Delaware, New York and California. The playbook is the set of standard positions that the plugin works from. Its disclaimer says that users under different legal systems, naming the EU, UK, Netherlands and Australia as examples, must customize the playbook in `.claude/legal.local.md` before relying on the plugin's analysis. The customized file should reflect your jurisdiction's specific legal requirements, standard contract terms and compliance obligations.